**Worked example: sorting a four-part proposal about MCP skills**

A developer brings a proposal to the Skills Over MCP Working Group (WG), which maintains the Skills extension of the Model Context Protocol (MCP). Skills here are structured instructions for agent workflows. The proposal has four parts, and each one meets a different rule.

**Part 1: add an optional capability to the extension's spec.** Assuming that the change is purely additive, it needs WG consensus followed by Core Maintainer approval. WG consensus alone settles only technical design within scope.

**Part 2: rework existing behavior in an incompatible way.** A breaking or fundamental spec change takes the same path of consensus and Core Maintainer approval, and wider review is added to it.

**Part 3: require all clients to adopt the new capability.** The group cannot grant this part. It may document a pattern for clients, but mandates on client implementations are out of its scope.

**Part 4: define an installable bundle that holds skills, servers, subagents, and configuration in a single artifact.** Plugin and bundle packaging is also out of scope, because it belongs to a broader packaging effort. Expanding the group's scope to take on such a topic would require Core Maintainer approval.

**Process questions.** The developer asks when parts 1 and 2 will be discussed. WG Leads decide meeting logistics and proposal prioritization autonomously. For an in-scope SEP (a numbered MCP proposal), they can also triage or close it themselves, with documented rationale. When the developer asks about becoming a WG Member, the answer is that WG Member sponsors give that approval.